Daniel MacArthur of the Garvan Institute of Medical Research attached a caution to his advice on AI adoption in Anthropic's customer Q&A. Empowering research teams to use agentic tools isn't easy, he said, and it may require substantial changes to things like IT governance. He nonetheless expected to see a massive difference over the next couple of years in the output of research organizations that succeed in doing it.